The "Model deprecations" page on Claude Platform lists lifecycle status and retirement commitments for every Claude model. Its URL is https://platform.claude.com/docs/en/about-claude/model-deprecations. Claude Fable 5.1 illustrates both kinds of information: its status is Active (legacy), and its retirement commitment is not sooner than September 1, 2027. The page gives status and commitments across all Claude models, not for one family alone.